**`CLAUDE_CODE_DISABLE_NONESSENTIAL_TRAFFIC` and command-sourced Claude Code plugins**

`CLAUDE_CODE_DISABLE_NONESSENTIAL_TRAFFIC` makes Claude Code skip the two background runs of a plugin's `command` source: the once-per-session run shortly after the session starts, and the run that happens when an enabled plugin's installed version is missing from the plugin cache. Explicit installs and updates still run the command with the variable set. The once-per-session run doesn't depend on the marketplace's auto-update setting or on `DISABLE_AUTOUPDATER`.